**Which breaker feeds the garage?**

Electricians using Siobhan's job-notes app photograph a whole breaker panel, and Claude Opus 5.6 lists the circuits. The handwritten labels are often misread. Her first fix zoomed in on the label strip alone, which left no way to match labels to breakers.

On the Claude API, an image that is too large might be resized before processing, and that can make text less legible. Claude Opus 5.6 is on the high-resolution tier, with a 2,576 px long edge and 4,784 visual tokens (28×28-pixel patches), and bigger photos are downscaled.

Siobhan should consider pre-resizing, cropping, or both, so that important text stays legible and not too small. Trimming the surrounding wall is a useful crop. Cutting away the breakers is not, since key visual context should not be removed solely to enlarge text.